**RFQ staleness and `MFG_RFQ_STALE_DAYS`**

RFQ staleness, in the Claude for Manufacturing plugin, is the number of business days an inquiry may wait on the customer before it is stale. RFQ means request for quotation. The default is 5 business days, and it carries the label *default, not plant-set* until the plant gives a number of its own. The `MFG_RFQ_STALE_DAYS` variable overrides the value, in the same way as the plugin's rate variables.